The tracer provider is the OpenTelemetry object that produces spans, the timed records of individual operations in a trace. Tracing in the Anthropic Go SDK runs through one. Timing matters: the provider has to be registered before the first SDK call that should be traced. In Go the registration is a single line, placed ahead of that call:

```go
otel.SetTracerProvider(provider)

client := anthropic.NewClient()
```

Here `provider` is a tracer provider built earlier, for example with `sdktrace.NewTracerProvider`.